# The Sample Claude Code Productivity Report

Anthropic's GitHub repository anthropics/claude-code-monitoring-guide is a guide to measuring the return on investment of Claude Code in a development organization. Among its files is `sample-report-output.md`, a sample "Claude Code Productivity Report." Claude Code generated it from two inputs: telemetry metrics, and the Linear MCP integration, through which it analyzed a team's issues and tickets in Linear. The numbers and tickets in the file are sample data, so they show what a report looks like and are not real results.

The report spans a single week, June 1, 2025 to June 7, 2025, and has seven parts in this order: an executive summary, usage metrics, Linear integration metrics, cost analysis, actionable insights, recommendations, and a session duration distribution. Its charts are written as Mermaid code blocks inside the Markdown file.

The usage metrics part opens with a pie chart of how often each of five Claude Code tools was used. In the sample, Read leads with 892, followed by Edit with 356, Bash with 204, MultiEdit with 128 and Write with 73. A short list of key metrics follows: a session count of 42, an average session duration of 28.5 minutes, and a tool acceptance rate of 78%. Acceptance is also given for three individual tools, with Edit at 81%, MultiEdit at 92% and Write at 65%.

Readers who want the same kind of report for their own team use the prompt template in `report-generation-prompt.md`, which a note at the top of the sample links to.